**What does `url_not_in_prior_context` mean? The page loads fine in my browser.**

The page being reachable isn't the issue. For security reasons, the web fetch tool on the Claude API fetches only URLs that have already appeared in the conversation context. Three places count:

* User messages
* Client-side tool results, meaning the results your application sends back from its own tools
* Earlier web search or web fetch results

You get `url_not_in_prior_context` when the URL never appeared earlier in any of these. You also get it when the URL appeared only in a place that the tool's optional `url_sources` parameter excludes, so check that setting if you use it.

With default settings, putting the link in a user message makes it eligible. Other checks, such as domain filtering, can still block the fetch with `url_not_allowed`.